A CSV that still needs repair is a poor result for a person who asked for a usable workbook. To get an Excel file with several tabs, conditional formatting applied, and VLOOKUP formulas that work, hand the task to Claude Cowork. You describe the spreadsheet you want, and Claude carries out the steps to build it. Cowork requires a paid Claude plan, and tasks that create files use more of your usage than a quick question.